How far a Claude Security scan has come can be read from the highlighted stage in the sequence Setup, Inventory, Sweep, Research, Panel, Report. Further detail comes from counts of tokens, agents, leads, candidates, and files and lines read, shown as space allows. Agents, components, verifier votes, the scan target and the narration each appear in the panels, and the repository, branch, sandbox state and elapsed time sit at the top. All of this is displayed by the full-screen view started with `claude-security --tui`.